**Our Claude apps gateway sends inference to Amazon Bedrock through a corporate proxy that only accepts hostnames. Do I need proxy-only egress for that traffic?**

Not for the Bedrock requests themselves. On a gateway with `HTTPS_PROXY` set, these requests already hand the hostname to the proxy by default:

- Amazon Bedrock upstreams
- Claude Platform on AWS upstreams
- Claude Models on Google Cloud (Anthropic managed) upstreams
- Google Cloud's Agent Platform upstreams
- Microsoft Foundry upstreams
- Google group lookups

Proxy-only egress (v2.1.277 or later), the mode in which the gateway sends hostnames to the proxy without resolving them, leaves all of these unchanged. It affects other traffic: `provider: anthropic` upstreams, Workload Identity Federation token exchange, `telemetry.forward_to` exports, and identity provider requests.